**Q: Our network inspects TLS, and the company root certificate is already in my OS trust store. Is there a separate Bedrock certificate setting I need for Claude Code's calls to AWS?**

There isn't. Claude Code uses its CA certificate store configuration for its requests to AWS, and that includes:

- model discovery
- token counting
- the STS and SSO role-credential calls that resolve your AWS credentials
- credential verification and model checks in the Bedrock setup wizard (`/setup-bedrock`)

For all of these, a corporate root certificate in the OS trust store or in a `NODE_EXTRA_CA_CERTS` bundle works with nothing Bedrock-specific added. Versions before v2.1.260 and v2.1.261 had gaps in this coverage, so if you see certificate errors on an older build, update to v2.1.261 or later.